**Q: If an SDK says it supports the latest MCP version, that means it's production ready, doesn't it?**

Not necessarily. SEP-1730, the Model Context Protocol (MCP) SDK tiering proposal created on 2025-10-29, rejected the idea of listing only the latest MCP version that an SDK supports, and it stated that version numbers alone do not indicate production readiness.

Support for a version may be incomplete. An SDK might, for example, cover a given spec date except for OAuth. A bare version listing also reveals nothing about maintenance commitment, issue response times, security patch timelines or dependency update policies. The proposal, now Final and kept as a historical record, instead defined three tiers that combine feature support with quality guarantees.